Someone who thinks a Model Context Protocol server was removed from `registry.modelcontextprotocol.io` by mistake can ask the maintainers to reconsider. The request states the server's name and explains why the server does not meet the removal criteria, which are illegal content, malware, spam, and being non-functioning. It is filed as an issue on the GitHub repository https://github.com/modelcontextprotocol/registry, the channel for appeals at the official MCP Registry, currently in preview.